Two components determine the token bill when Claude edits files over the Messages API. The first is the ordinary input and output usage of the request, charged at the standard rates of whichever Claude model handles it. The second is a set quantity of extra input tokens that comes from including the file-editing tool, and that quantity varies with the model generation. This is how the text editor tool, named `str_replace_based_edit_tool` in a request, is priced, and other tools used with Claude share the same structure.